Employees keep asking Nadia, a head of people operations, what they may and may not do with AI at work. She has started a one-page answer but is unsure how blunt the "don't" list should be.

In the AI governance framework described by Anthropic's Enterprise AI Transformation Guide, this document is the organization's usage guidelines. They clarify acceptable applications while explicitly prohibiting problematic uses. The guide gives three examples of uses to prohibit: processing personally identifiable information in public AI models, making employment decisions without human oversight, and generating content that could expose the organization to legal liability. Nadia's page would therefore have two parts, one describing acceptable applications and one stating the prohibitions outright. Usage guidelines sit beside access controls, quality standards and compliance protocols as critical components.